**We flipped Claude Opus 4.6 from budgeted thinking to adaptive and got a prompt cache miss, even though the prompt text never changed. Did we break caching?**

No, one miss at that point is expected. The Claude API counts the thinking settings as part of the cached prompt. Going from extended thinking (`"enabled"` with `budget_tokens`) to adaptive thinking (`"adaptive"`) alters those settings, so the first request after the switch doesn't match what was cached, however identical the text is.

The reverse trip behaves the same way. If you roll back on Claude Opus 4.6 or Claude Sonnet 4.6 by restoring the budget between turns, the request that follows also misses the cache. Keep both misses in mind when you read cache results around a migration.